**How the gateway proves its identity to the identity provider**

Besides signing developers in from Claude Code, a Claude apps gateway has to authenticate itself to the identity provider (IdP). There are two ways, and the IdP's credential style decides between them. Where the IdP works with certificate credentials, you upload a certificate to the gateway's OAuth registration, and the gateway uses that certificate. Otherwise the credential is the registration's client secret.